# Worked example: one feature, three Claude Code sessions

This illustration applies the workflow that Ambral CTO Jack Stettner described in Anthropic's November 17, 2025 article on YC startups. He said it prevailed over the other workflows he tried; it was influenced by some of Dexter Horthy's work at HumanLayer. After trying every coding tool and basically every model, Stettner thought Anthropic's models were "the best at tool use right now, and that translates to code."

Suppose a developer wants to add a search box to an app with Claude Code, Anthropic's agentic coding tool.

**Session 1, research.** She asks only for background on the relevant parts of the codebase and receives a long research document. Stettner used Opus 4.1 for this phase.

**Session 2, planning.** She starts a new session and supplies the distilled conclusions, not the earlier conversation's history. The article recommends this separation because it prevents context contamination. She asks for a Markdown plan in discrete phases and revises it. Stettner used Opus 4.1 here too. She writes the request as an ordered list with nested bullets, following Vulcan CEO Tanner Jones, who said prompts from people skilled at such structures may execute better. Jones held that understanding language and critical thinking is enough to use Claude Code well, and that humanities graduates might have a marginal edge because language is the medium.

**Session 3, implementation.** A third session carries out the plan phase by phase; Stettner's model for this was Sonnet 4.5. She reads the chain of thought, sees an early tool call head toward the wrong part of the app, and interrupts, as Jones advised. The article notes that catching a wrong direction in the first few tool calls saves significantly more time than letting a misguided approach finish, especially when multiple instances are running.